To get the serving model's entries after a mid-stream server-side fallback, code reading a Claude Messages API stream looks at the final `message_delta` event, which carries the `input_transformations` array a second time. The array's first appearance is on the `Message` object inside `message_start`. This is beta behavior that applies under the header `thinking-binding-controls-2026-08-01`.